When Claude Code looks at a user's credentials and can't read a claude.ai organization from them, session start can fail. A developer trying to begin a session on a GitHub Enterprise Server repository (supported on Team and Enterprise plans only) should treat this as a sign-in problem and look at which account is in use. The message for this failure is:

```text
Unable to get organization UUID
```